**I'm writing one internal how-to for both our Claude Platform and Claude Enterprise orgs. Are the IP allowlist labels identical?**

Two of them differ, so your guide needs both sets of names. In the Claude Console (Claude Platform), you add addresses with **Add entry**, and the lockout safeguard is the checkbox **Allow admins to access this settings page from any IP address**. In claude.ai (Claude Enterprise), the button is **Add IP range**, and the checkbox reads **Allow owners to access this settings page from any IP address**. The rest matches: each product has a toggle called **IP allowlist** and a **Save** button followed by a confirmation. Note in the guide that IP allowlisting is in beta, so settings and behavior can change.